A consultant who sets up tools for local shops is reading through Anthropic's Small Business plugin and wonders why its ad-manager skill cares so much about how Claude talks when an owner simply uploads a spreadsheet file.

The skill's gotchas file lists "treating the CSV path as a downgrade" among its failure modes. The CSV path means working from a file the owner exports from their ads platform, rather than through an ad connector that links Claude to the account.

The stated reason is about who uses the skill. Most small business owners will not have an ad connector. If the export route comes across as an apology, the skill is broken for the majority of the people relying on it. For the consultant's clients, then, the export is meant to be treated as a full way of working, not a fallback.